**Shape of a `completion/complete` request for a resource template**

`completion/complete` is the Model Context Protocol (MCP) method that asks a server to suggest parameter values. In protocol version 2026-07-28, a request about a resource template (a parameterized URI) identifies the template in `ref`, using the type `ref/resource`. The `argument` object gives the name of the parameter being typed and its current text, and `context.arguments` holds the values resolved so far.

```json
{
  "jsonrpc": "2.0",
  "id": 3,
  "method": "completion/complete",
  "params": {
    "ref": {
      "type": "ref/resource",
      "uri": "travel://flights/{origin}/{destination}"
    },
    "argument": {
      "name": "destination",
      "value": "Bar"
    },
    "context": {
      "arguments": {
        "origin": "JFK"
      }
    },
    "_meta": {
      "io.modelcontextprotocol/protocolVersion": "2026-07-28",
      "io.modelcontextprotocol/clientInfo": {
        "name": "example-client",
        "version": "1.0.0"
      },
      "io.modelcontextprotocol/clientCapabilities": { "elicitation": {} }
    }
  }
}
```